**Worked example: reading the response of Update External Key**

An administrator calls the Claude API's Update External Key endpoint for an AWS key and receives this 200 response:

```json
{
  "id": "ekey_01SDCCSbTxrXDpWc1phhtcfK",
  "attachment": {
    "type": "attached"
  },
  "created_at": "2024-10-30T23:58:27.427722Z",
  "display_name": "prod-us-key",
  "geo": "us",
  "provider_config": {
    "kms_arn": "arn:aws:kms:us-east-1:111122223333:key/abcd1234-5678-90ab-cdef-000011112222",
    "type": "aws",
    "region": "us-east-1",
    "role_arn": "arn:aws:iam::111122223333:role/anthropic-cmek"
  },
  "type": "external_key",
  "updated_at": "2024-10-30T23:58:27.427722Z",
  "user_profile_id": "uprof_01SDCCSbTxrXDpWc1phhtcfK"
}
```

*What is the object?* It is an `ExternalKey`, with `type` set to `"external_key"`: a CMEK (customer-managed encryption key) config owned by the caller's organization. Its scope is the organization, and workspaces attach to it. The top level also holds `id`, `attachment`, `display_name`, `geo`, `provider_config`, `user_profile_id` and the timestamps `created_at` and `updated_at`.

*Which provider holds the key?* Inside `provider_config`, `"type": "aws"` names the provider. `kms_arn` is the ARN of the KMS (key management service) key, `region` is `us-east-1`, and `role_arn` points to the role `anthropic-cmek`.

*Could a later request replace that block?* The request body has an optional `provider_config` parameter for the KMS provider identity and auth coordinates. Its value is an `AWSExternalKeyConfig`, `GCPExternalKeyConfig`, `AzureExternalKeyConfigParam` or null. A change is ruled out once any workspace references the config. From then on the provider fields are effectively immutable, since decrypting existing encrypted data depends on the config.